A bird identification app's developer is writing calendar-based test cases for a checker of Anthropic's access records and wants to know which dates change the list of mandatory signers.

In the Access Transparency transparency log (beta, Compliance API), a newly fetched checkpoint, the log's signed statement, must be signed by the required keys. Those start as the keys that Anthropic's Published key fingerprints table lists as signing on the fetch date, minus any key whose algorithm the verifier does not support. Two date rules adjust the list.

First, the ML-DSA-65 key is left out before February 12, 2027, so tests should cover a fetch before that date and one on or after it. Second, on the switch date of a planned rotation, the verifier requires the old ECDSA key or the new one, whichever the checkpoint names. A test for that day should try a checkpoint naming each key.